The `name` value in a Claude Code plugin's `plugin.json` manifest has to meet several requirements set out in the plugin-dev plugin's manifest reference. It must be unique across all installed plugins. Only lowercase letters, numbers and hyphens are allowed, which excludes spaces and special characters. The first character must be a letter, and the last must be either a letter or a number.

```json
{
  "name": "api-tester"
}
```